On his first evening with Zoom's media streaming, hobbyist developer Kwame gets the number 3 back as a result and cannot tell whether it means progress or rejection.

It is a rejection. RTMS_STATUS_CODE is the Zoom RTMS enum of result codes, listed in the partner-built Zoom plugin for Claude, and in it success is 0, STATUS_OK. Code 3 is STATUS_INVALID_SIGNATURE, so the signature is the thing to inspect. Codes 1 to 7 each name something invalid: 1 STATUS_INVALID_MESSAGE_TYPE for the message type, 2 STATUS_INVALID_RTMS_STREAM_ID for the RTMS stream ID, 3 for the signature, 4 STATUS_INVALID_PAYLOAD for the payload, 5 STATUS_INVALID_EVENTS for the event list, 6 STATUS_INVALID_EVENT_TYPE for an event type and 7 STATUS_INVALID_MEDIA_TYPE for a media type. Codes 5 and 6 are easy to confuse: 5 concerns the list of events, and 6 concerns the event type.